# Questions and answers about Claude Code dynamic workflows

**How does a workflow differ from a subagent, a skill, or an agent team?**
A workflow is a script that the Claude Code runtime executes. A subagent, by comparison, is a worker Claude spawns. A skill is a set of instructions Claude follows, and an agent team is a lead agent supervising peer sessions.

**Which part of each one can be repeated?**
Subagents let you repeat the worker definition, skills the instructions, and agent teams the team definition. With a workflow, the orchestration itself is repeatable.

**When is a workflow the right tool?**
Use one when a single conversation cannot coordinate the number of agents the task needs. It also fits when you want the orchestration codified as a script that can be read and rerun.

**What tasks typically fit?**
Common cases are a bug sweep or audit across a whole codebase, a large migration such as one covering 500 files, and a research question whose sources must be checked against each other. A hard plan also qualifies when it is worth drafting from several independent angles before you commit to one.

**How do I get a workflow for my own task?**
Have Claude write one. After a run does what you wanted, save it as a command of your own. Saved workflows show up in `/` autocomplete alongside the bundled ones, such as `/deep-research`.

**Who can use them?**
Dynamic workflows are open to all paid plans, Anthropic API access, Amazon Bedrock, Google Cloud's Agent Platform, and Microsoft Foundry. On Pro, turn them on from the Dynamic workflows row in `/config`.